A HIPAA-ready Enterprise plan leaves the **Security posture** row off the **Admin permissions** tab of custom roles in claude.ai. Because **Can view** and **Can manage** are settings in that row, organizations on such a plan cannot use them. Whenever the row is absent, three roles alone give access to the Security posture page: **Owner**, **Primary owner**, and a custom role with **Owner access**.